Closing an incident can leave two temporary changes to reverse for a Claude Enterprise responder: the raised spend cap and the extra access gained by joining an incident-responders group. Reverse them together once the incident system reports the incident as closed. The cap is put back with the Spend Limits API. The access is withdrawn by ending the group membership, which takes the group's ID and the member's user ID in this request:

```
DELETE /v1/organizations/rbac_groups/{rbac_group_id}/members/{user_id}
```